Some of the PDFs that a garden center's plant-care assistant uploads to Claude are permanent growing guides, while others are short-lived sale flyers. The Go developer has been telling the two kinds apart with a filename prefix and would like a signal from the platform itself.

File metadata from the Claude API's Files API carries it. In the Claude API Go SDK, the `ExpiresAt` field is the zero `time.Time` when a file has no expiry, so Go's standard check works:

```go
// meta is the metadata returned by client.Files.Upload
if meta.ExpiresAt.IsZero() {
    fmt.Println("no expiry")
}
```

Requests should go through `client.Files` with no beta header, which needs Go SDK 1.65.0 or later now that the Files API is out of beta. Requests that still send the old `files-api-2025-04-14` header get the expiry value back only when it is set.